Two Google Cloud offerings with similar names lead to different instructions. The Google managed version of Claude Models on Google Cloud comes with dedicated setup steps, while the Anthropic managed version shares the setup for other platforms with Claude Platform on AWS. Amazon Bedrock also has a procedure of its own, and Claude Platform uses the main steps. Anywhere else the feature can be offered, the cloud provider's account team is the contact. These are the routes for offering customers Enterprise Frontier Safeguards (EFS), a beta limited to select models.